A stream loop that gathers subagent tool calls and replies once it sees an idle event is built on the wrong trigger for one configuration of Claude Managed Agents (beta) multiagent sessions. There, each call from a subagent (an agent that the coordinator delegates to, running in its own thread) is answered individually, at its own event. The configuration in question is the use of async tools.